`disableSideloadFlags` is a Claude Code managed setting that acts when Claude Code starts. With it on, Claude Code rejects the flags that would otherwise sideload a plugin, an agent, or an MCP config for a single run. It belongs in managed settings, the policy owned by a platform or IT admin.

```json
"disableSideloadFlags": true
```

The key does not reach skills and agents kept in a home directory or a repo's `.claude/` folder; `strictPluginOnlyCustomization` handles those.